**The per-marketplace plugin limit**

The per-marketplace plugin limit in Claude Enterprise is 1,000. It is among the upload requirements that the Plugins API applies when you create a plugin or a version. The count covers every plugin in that marketplace, including those the API does not list, so the number of results from a plugin listing can be lower than the number counted. Anthropic can raise the limit.